Claude in Chrome, the extension that lets Claude read, click, type, and navigate on web pages for you, handles several steps of calendar prep. It can open your Google Calendar and check the attendee list of each meeting. It can then switch to Gmail and search for relevant threads with those people. It can also book conference rooms. You need to be logged into both Google Calendar and Gmail for this to work.